**Code review: swapped client IDs in a Python token provider for the Claude API on AKS**

A pull request adds Workload Identity Federation to a Python worker on Azure Kubernetes Service (AKS) that uses Entra Workload Identity. Its helper fetches a Microsoft Entra token for the Anthropic SDK, and the submitted form data contained this mistake:

```python
"client_id": "<APP_ID>",
"scope": f"api://{os.environ['AZURE_CLIENT_ID']}/.default",
```

The reviewer pointed out that the IDs are reversed. `AZURE_CLIENT_ID`, which the workload identity webhook injects, is the managed identity's client ID and says who is calling. `<APP_ID>` is the client ID of the app registration representing the Claude API audience, and it goes in the scope to request a token addressed to that audience. The corrected version:

```python
import os
from pathlib import Path

import anthropic
import requests
from anthropic import WorkloadIdentityCredentials


def fetch_entra_token_via_federation() -> str:
    federated_token = Path(os.environ["AZURE_FEDERATED_TOKEN_FILE"]).read_text()
    response = requests.post(
        f"https://login.microsoftonline.com/{os.environ['AZURE_TENANT_ID']}/oauth2/v2.0/token",
        data={
            "client_id": os.environ["AZURE_CLIENT_ID"],
            "grant_type": "client_credentials",
            "scope": "api://<APP_ID>/.default",
            "client_assertion_type": "urn:ietf:params:oauth:client-assertion-type:jwt-bearer",
            "client_assertion": federated_token,
        },
        timeout=5,
    )
    response.raise_for_status()
    return response.json()["access_token"]


client = anthropic.Anthropic(
    credentials=WorkloadIdentityCredentials(
        identity_token_provider=fetch_entra_token_via_federation,
        federation_rule_id=os.environ["ANTHROPIC_FEDERATION_RULE_ID"],
        organization_id=os.environ["ANTHROPIC_ORGANIZATION_ID"],
        service_account_id=os.environ["ANTHROPIC_SERVICE_ACCOUNT_ID"],
        workspace_id=os.environ.get("ANTHROPIC_WORKSPACE_ID"),
    ),
)
```

The reviewer approved passing the function itself, without calling it. The Python SDK runs the exchange at `POST /v1/oauth/token` and calls the provider again for each refresh, and each call returns the Entra access token as a string. Other SDKs name the option `identityTokenProvider` (TypeScript), `identityProvider` (PHP), `IdentityTokenProvider` (C#), `option.WithFederationTokenProvider()` (Go), `IdentityTokenConfig` (Java) and `.identity_token()` (Rust). After construction, the worker calls `client.messages.create(...)` in the normal way.